One replacement, Claude Haiku 4.5, was recommended for two older Haiku models on February 19, 2026, but the urgency differed. Users of the first saw errors on the Claude API immediately, while Amazon Bedrock and Google Cloud kept offering it. That retired model was Claude Haiku 3.5, `claude-3-5-haiku-20241022`. Users of the second received a deprecation notice that set April 20, 2026 as the retirement date. That deprecated model was Claude Haiku 3, `claude-3-haiku-20240307`.